A developer who wants a worked example of measuring how long an agent takes to respond on the Claude API can start from code that already runs. Anthropic provides a notebook that takes a sample agent and constructs an evaluation of its latency, meaning the time spent processing a prompt and producing a response. That notebook belongs to the Claude Cookbook under the title "latency optimization on the Claude API", and its address is https://platform.claude.com/cookbook/latency-optimization-latency-optimization.